# Lecture notes: starting from an empty Claude Tag configuration

A simple way to learn inheritance in Claude Tag (API in beta, Claude Enterprise only) is to begin with nothing stored and add one value at a time.

**The levels.** Settings can be stored on a channel, on its workspace, or in the organization's Slack defaults, listed from nearest to broadest. Each level is known as a Claude Tag scope. Code channels and channels shared across an Enterprise Grid can have an additional level; the channel here is neither.

**Stage 0: no level sets anything.**

| Setting | Result |
| --- | --- |
| `enabled` | `true` |
| `guest_policy` | `{"type": "restrict"}` |
| `model` | `null`, meaning the product's default model |
| `instructions` | `null` |
| `environment_id` | `null` |
| `reply_mode` | `null` |

**Stage 1: the workspace stores `enabled` as `false` and `model` as `opus`.** The channel stores nothing, so the workspace is the nearest level with a value for both. Claude is off in the channel, and the model that applies is `opus`.

**Stage 2: the channel stores `enabled` as `true`.** Claude is now on there. The model is still the workspace's `opus`, because each setting is resolved by itself and an override of one leaves the rest inherited.

**Stage 3: the workspace and the channel both store `instructions`.** Neither text wins. They are joined, the workspace's first.

**Summary of the rules.** The nearest level that sets a value decides `enabled`, `model`, `environment_id` and `guest_policy`. Every level contributes to `instructions`. For `reply_mode`, only the channel's own value counts, so it remains `null` through all four stages.